**Glossary: the vocabulary of a preserved-thinking measurement**

These terms apply to Claude API models with preserved thinking (Claude Fable 5.2, Claude Mythos 5.2, Claude Fable 5.1, Claude Mythos 5.1, Opus 5.5+, Sonnet 5.5+ and Claude Haiku 5.5). Each `thinking` block's `signature` records the `system` prompt, `tools` and earlier messages that produced it, and the API requires a match when the block is sent back.

**Entry.** One item in a response's `input_transformations`. In `drop_block` mode it reports a thinking block that failed the check and was dropped. An invalid block fails afresh on every later request that carries it, so totals of entries per request overstate the breaks.

**New dropped block.** A dropped block not seen earlier in the same conversation. This is the unit to count.

**`distinct_dropped_blocks`.** A field in the per-conversation summary of `drop_block_probe.py`, the script that replays captured requests. It gives the number of turns of reasoning that the conversation lost. The patterns seen are listed beside it.

**`first_break_turn`.** The same summary's field for the turn where the conversation first broke. Hold it against the harness code (the application code that builds requests) to find the edit.

**Baseline.** The share of conversations in the test slice that have a first break. Together with the first-break turns, it sums up a measurement, and the migration starts from it.

**Client-side digest.** A hash that you log per request over the canonical `system`, the name-keyed `tools`, and `messages` up to each replayed thinking block. The request whose digest differs is the request after the edit.